Tomasz, a cloud engineer, is adapting an example to run through Bedrock and isn't sure the usual model name applies. According to the CLAUDE.md of Claude Cookbooks (anthropics/claude-cookbooks), Bedrock model IDs follow a different format, using the base Bedrock model ID from the docs:

- Opus 5.5: `anthropic.claude-opus-5-5`
- Sonnet 5.5: `anthropic.claude-sonnet-5-5`
- Fable 5.1: `anthropic.claude-fable-5-1`
- Haiku 5.5: `anthropic.claude-haiku-5-5`

Global endpoints are recommended, and they are reached by prepending `global.`, as in `global.anthropic.claude-opus-5-5`.

One condition decides whether these IDs fit his case. They are for Bedrock's Messages-API endpoint. Integrations that only go through InvokeModel, for example `boto3` `invoke_model` or fine-tuning jobs, use the dated form instead, such as `anthropic.claude-haiku-4-5-20251001-v1:0`. Tomasz therefore checks which route his code takes before choosing an ID.